An operations engineer plans to run three copies of his team's Slack assistant instead of one. He worries that a retried notification could land on a different copy and be handled twice.

His assistant is the Slack × Claude Managed Agents quickstart bridge from `anthropics/claude-quickstarts`. Both senders retry deliveries: Anthropic reuses the same top-level `event.id`, and Slack reuses the same `event_id` inside the body. The bridge dedupes on these IDs with in-memory `seenEventIds` Sets, so each running copy knows only the events it has seen itself.

For idempotency across multiple instances in production, the bridge's `skill.md` says to replace those Sets with Redis or a database. Its dedupe rules still matter: an Anthropic ID is marked handled only once handling has finished, and a duplicate that arrives while the first attempt is still running gets a 503, not a 204.